**Switching models can break a request that requires a tool call**

The following Claude Messages API setting is accepted by Claude Haiku 5.5 but fails with a 400 error after a switch to Claude Sonnet 5.6:

```json
{ "tool_choice": { "type": "any" } }
```

The type `tool`, which names a single tool, fails in the same way. Both types force a call, and forcing is rejected by Claude Sonnet 5.6, Claude Sonnet 5.5, Claude Opus 5.6, Claude Opus 5.5, Claude Mythos 5.2, Claude Mythos 5.1, Claude Fable 5.2 and Claude Fable 5.1.